**Switching from Anthropic managed to Google managed Claude on Google Cloud. Does our `server-side-fallback-2026-07-01` header still cover fallback credit afterward?**

It isn't among the listed options after the switch. Fallback credit is a Messages API beta in which a refusal returns a token that reduces the bill for a retry on another model. Claude Models on Google Cloud (Google managed) lists just two headers for it: `fallback-credit-2026-07-01` or `fallback-credit-2026-06-01`. Claude Models on Google Cloud (Anthropic managed) takes either of those, and additionally `server-side-fallback-2026-07-01` or `server-side-fallback-2026-06-01`. You can change to `fallback-credit-2026-07-01` ahead of the migration, because both offerings accept it. One more difference: on Google managed, the token is bound to your caller identity, as there are no workspaces.